**Q: It's called a "beta header," so on bedrock-runtime I just attach `compact-2026-09-04` as a header to get background compaction for Claude, correct?**

Not on that platform. On Amazon Bedrock (bedrock-runtime), the `compact-2026-09-04` beta goes in the request body. Background compaction, the beta feature that writes a conversation summary while new turns continue on the full history, is available there through the InvokeModel API. So two things need to be right in your integration: make the call with InvokeModel, and put the beta value in the body of that request. You also need a model that bedrock-runtime supports for this feature, such as Claude Opus 5.6, Claude Sonnet 5.6, or Claude Haiku 5.5.